Two founders of a pet-food startup have a name they love and a launch date approaching. They want to check it, have a fallback if someone else holds something too close, and get the filing paperwork started.

Haloo Trademark Clearance, which connects Claude to Haloo through the Claude marketplace, covers three requests that match their list. They can ask Claude to run a clearance search for the new brand name. If conflicts are found, they can ask Claude to suggest alternative name options. They can also ask Claude to draft a trademark application with the best filing strategy given the results. The second and third requests depend on what the search returns: alternatives come into play when conflicts appear, and the filing strategy in the draft application follows from the search results.